An online furniture retailer moved its operations tools to a new domain and left a redirect at the old address. Browsers followed it without trouble, but the notices that Anthropic used to send about the company's storage buckets stopped completely.

Those notices come from organization webhooks, a beta feature of the Claude API, and Anthropic automatically disables an endpoint in three situations:

* The endpoint answers with a redirect (`3xx`).
* Its URL resolves to a non-public IP address.
* Deliveries to it keep failing.

The retailer hit the first one. While an endpoint is disabled, Anthropic skips its events and never sends them afterward.

To recover, send an update to `POST /v1/organizations/webhooks/{webhook_endpoint_id}` with the final `url` and `"state": "enabled"`, including the `anthropic-beta: webhooks-2026-10-07` header. Then check the buckets directly, since the skipped events won't be replayed.